**Does Claude Security have any real track record yet, or is it too new to have been used much?**

It has already seen wide use by Anthropic's account. In its October 21, 2026 announcement of a new version of Claude Security, Anthropic said that since the vulnerability-scanning product entered public beta in April, thousands of organizations had used it to find over a million vulnerabilities. Those figures are Anthropic's own and cover the period from the April public beta up to that announcement. The version released on October 21, 2026 was also a public beta, offered to Claude Enterprise customers.